**A message one colleague saw once and another keeps seeing**

Ingrid opened Claude Code in her terminal after an update and saw a message at the top about how the session was starting. It never came back. Her colleague Wale, who uses the VS Code extension, sees a similar message whenever he opens a new conversation and asked whether something was broken.

Both are seeing expected behavior. The first time the built-in default starts someone's session in auto mode, the permission mode where a classifier model reviews actions, Claude Code shows a notice linking to the permission modes page. That default applies in terminals and the extension with v2.1.283 or later, and under narrower conditions on earlier versions.

In a terminal the notice appears once, at the top of the session. In the VS Code extension it appears on the new-conversation screen until dismissed, so Wale only needs to dismiss it.